Nearing a rate limit and hitting one are reported differently by the Python Agent SDK: the first shows up as `"allowed_warning"` and the second as `"rejected"`. The only other possible value is `"allowed"`. These three strings form the `RateLimitStatus` type, and they appear in the `status` field of `RateLimitInfo`, the object that a `RateLimitEvent` message carries as `rate_limit_info`.

```python
def limit_was_hit(info: RateLimitInfo) -> bool:
    return info.status == "rejected"
```